The weekly Claude Opus report on conversations with Sage, the Epilepsy Foundation's AI assistant, had been running for about six weeks when David-Alexandre Jost described it to Anthropic. Jost, the Foundation's Chief Technology and Innovations Officer, said it got better each time, partly because he gave feedback every week on which conversations to focus on. He named two kinds of insight it produced: conversations worth sharing with the team as a great story, and conversations pointing to a problem on the prompt side where a guardrail needed tightening.